# Checklist: how far to trust an email address from signing in with Claude

Signing in with Claude (beta) puts the person's address in the ID token's `email` claim when the app requests the `email` scope. Whether the address is verified and whether it can receive your mail are separate questions. Run these checks on the ID token from a sign-in.

- **Test for `true`, not for `false`.** `email_verified` never holds `false`. It is `true` or missing, so a rule such as "block if false" never fires. Count a missing claim at sign-in as unverified, and remember that the claim requires the `email` scope.
- **Know what earns `true`.** Three ways of signing in to Claude produce it:

| Sign-in method | Condition |
| --- | --- |
| Google | Google reports the address as verified |
| The organization's single sign-on (SSO) | The address belongs to one of the organization's verified domains |
| Emailed sign-in link or code | Anthropic sent it to the address, and the person signed in with it |

- **Don't infer verification from `amr`.** That claim reports the method as a one-value array. `fed` groups Google, Apple, Microsoft and SSO, which is a wider set than the table's Google and SSO rows. `otp` groups emailed sign-in links, sign-in codes and organization invite links. With any other method, `amr` doesn't appear.
- **Look at the domain before sending mail.** Addresses on `private.icloud.com` or `privaterelay.appleid.com` are Apple relay addresses, and delivery of your messages isn't assured. Prompt the person for a contact address.